**Design note: keeping a lookup assistant brief and fast on Claude Sonnet 5**

**Context.** The assistant answers product questions through the Claude API using Claude Sonnet 5 and a large system prompt. The product calls for a consistently short style and low latency.

**Response length.** Claude Sonnet 5 matches length to task complexity: simple lookups usually get short answers and open-ended analysis gets longer ones. Because this product depends on a particular verbosity, the prompt might need tuning. We add:

```text
Provide concise, focused responses. Skip non-essential context, and keep examples minimal.
```

If a specific habit such as over-explaining appears, we will include positive examples of suitably concise replies. These tend to work better than negative examples or instructions listing what to avoid.

**Thinking frequency.** Adaptive thinking, in which the model emits thinking blocks before responding, can trigger more often than wanted when a system prompt is large or complex. Its triggering responds to prompting, so if that happens we will add the following and measure the effect on performance:

```text
Thinking adds latency and should only be used when it will meaningfully improve answer quality, typically for problems that require multistep reasoning. When in doubt, respond directly.
```

**Effort.** The effort parameter trades capability for speed and cost. Claude Sonnet 5 honors it strictly, and at `low` or `medium` it confines itself to what was asked. That helps latency and cost here. The known risk is under-thinking if a moderately complex question arrives while running at `low`.